Section 2.3, Risk/Benefit Assessment, is part of the Introduction that Claude drafts under the clinical-trial-protocol skill in Anthropic's anthropics/healthcare GitHub repository. Its instructions sit in `02-protocol-foundation.md`, the skill's Step 2 file, titled "Clinical Protocol Foundation". That file divides the assessment into three lettered subsections: A. Known Potential Risks, B. Known Potential Benefits, and C. Assessment of Potential Risks and Benefits. The skill's README states that generated protocols are preliminary and do not constitute FDA or IRB determination or approval.